**SKILL.md writing guidelines in skill-creator**

SKILL.md is the required file of every Claude skill, made of YAML frontmatter followed by Markdown instructions. The skill-creator skill in Anthropic's financial-services repository gives two rules for writing it. The first is "Always use imperative/infinitive form." The second is that the frontmatter contains `name`, which is the skill name, and `description`, with no other fields included.